**List of skills in Claude for Legal's privacy plugin?**

The `privacy-legal` plugin has eight skills: `cold-start-interview`, `use-case-triage`, `dpa-review`, `dsar-response`, `pia-generation`, `reg-gap-analysis`, `policy-monitor` and `matter-workspace`. Each one has a matching command with the `/privacy-legal:` prefix:

```
/privacy-legal:cold-start-interview
/privacy-legal:use-case-triage [activity]
/privacy-legal:dpa-review [file]
/privacy-legal:dsar-response
/privacy-legal:pia-generation [feature]
/privacy-legal:reg-gap-analysis [regulation]
/privacy-legal:policy-monitor
/privacy-legal:matter-workspace
```

In those names, DPA stands for data processing agreement, DSAR for data subject access request and PIA for privacy impact assessment. The bracketed words show the argument that four of the commands take: an activity, a file, a feature or a regulation.